**Custom artifacts in Claude**

Custom artifacts let people build tools in Claude and share them. Claude Academy has a tutorial on the subject titled "Build and share tools in Claude with custom artifacts," which takes 9 minutes and is listed under "Learn more" on the Claude product page. Artifacts are also one of the topics that Claude 101 covers.